# Listing environments in the Claude API

The Claude API has a beta method called List Environments, reached with `GET /v1/environments`. It returns environments in pages: each response holds one batch of results and a token that leads to the next batch.

Three optional query parameters shape the result:

| Parameter | Type | Default | Purpose |
|---|---|---|---|
| `include_archived` | boolean | false | Adds archived environments to the response |
| `limit` | number | 20 | Caps how many environments come back (minimum 1, maximum 1000) |
| `page` | string | none stated | Opaque cursor taken from the previous response |

A request with no parameters therefore returns at most 20 environments, and none of them are archived ones. A caller who wants archived environments as well has to set `include_archived` to true. A caller who wants larger batches raises `limit`, which can go as high as 1000.

The response body has two fields. The first, `data`, is an array of `BetaEnvironment` objects, one per environment. The second, `next_page`, is either a string or `null`. When it is a string, it is the token for the following page, and the client sends it back as the value of `page` in its next request. When it is `null`, no more results are available and the listing is complete.

The names on the two sides of this exchange differ: the token arrives as `next_page` and is sent as `page`. Because the cursor is opaque, a client copies the value exactly as received instead of building one or reading meaning into it.